**Limiting extracted entities to five types**

An extracted entity can be held to PERSON, ORGANIZATION, LOCATION, EVENT or ARTIFACT by declaring its type as a Python `Literal` in the schema given to Claude. Alongside that type, each entity needs a name and a description, and each relation needs a source, a predicate and a target. The Claude Cookbook knowledge graph guide expresses this in Pydantic and wraps both lists in `ExtractedGraph`:

```python
class Entity(BaseModel):
    name: str
    type: Literal["PERSON", "ORGANIZATION", "LOCATION", "EVENT", "ARTIFACT"]
    description: str

class Relation(BaseModel):
    source: str
    predicate: str
    target: str

class ExtractedGraph(BaseModel):
    entities: list[Entity]
    relations: list[Relation]
```